**Q: We're only ten days into the month. How can I guess where our Zoom Video SDK minutes and cost will land by month end?**

The partner-built Zoom plugin (anthropics/knowledge-work-plugins) has a linear projection in its minutes-calculation guide: `projectMonthlyUsage(currentUsage, dayOfMonth, daysInMonth)`. It divides usage so far by the day of the month to get a daily average, then multiplies that average by the number of days in the month.

```javascript
const dailyAverage = currentUsage / dayOfMonth;
const projectedTotal = dailyAverage * daysInMonth;
```

For instance, 9,000 minutes on day 10 of a 30-day month gives 900 per day and 27,000 projected. The projected total is then passed to `estimateMonthlyCost`, the guide's tiered cost calculator with example rates, and the result is returned as `projectedCost`.